**Q: Newer Claude models are always more efficient, right? I was going to move from Claude Fable 5.1 to Claude Fable 5.2 and book the savings.**

Don't book them until you have measured. An upgrade can lower spend, but the direction is not guaranteed, and this pair shows why. On a coding benchmark, Claude Fable 5.2 at its default effort cost more per solved task than Claude Fable 5.1. On one research benchmark, Claude Fable 5.2 cost less per task but also scored lower.

Run both models on your own Claude API workload and read cost and quality together. A lower price per task counts as a saving only if accuracy holds.